**Can Claude Code recommend our internal plugins to people when they're relevant?**

We have a company plugin marketplace, but nobody browses it. Is there a way for Claude Code to nudge developers toward the right plugin?

Yes. Claude Code can suggest installing a plugin from your organization's marketplace when a user's session matches signals that you define for that plugin. Signals include the working directory, files Claude has read, and commands Claude has run. To define them, add a `relevance` block to the plugin's entry in `marketplace.json`. One condition applies: an administrator has to allowlist the marketplace in managed settings, and until that happens, users in the terminal see no suggestions from it.